A new graduate student, Ahmed, is eager to try Claude on his thesis project and is about to paste in a folder of unpublished results to see what happens. He has not thought about what role he wants the AI to play or which files he would rather keep to himself.

The Claude Academy course AI Fluency for Scientists (beta) asks learners to pause at this point. Its opening section, "Lay the groundwork," advises that before giving an AI your work you should develop a plan for how you will collaborate with it and decide what data you feel comfortable sharing. Ahmed would come out of that section understanding different approaches to collaborating with AI and holding a set of rules for what he shares. Later exercises in the course rely on those sharing rules.